# Questions about Claude Tag tokens in gateway logs

These answers apply to gateways connected through Claude Tag's **Federated agent access**.

**Every request from Claude gets 401 or 403, even the connection check. Where do I start?**
When the check's token for the **Control subject**, a reserved agent, is refused along with everything else, one standard check has a wrong value: audience, issuer, signing keys, time, or subject. The gateway's log of which check failed is the quickest lead. With no log entry, compare each setting against the values in the **Connect a gateway** dialog, which appear before you enter an address.

**How long is a token valid?**
Its `exp` claim falls 10 minutes after issue, and its `nbf` claim makes it valid from 15 seconds before issue.

**How much clock tolerance should the gateway allow?**
Allow up to 60 seconds of skew when checking `exp`. Also make sure that the gateway's own clock is right.

**Claude reuses a token for about five minutes. Why do new token IDs appear sooner?**
A busy session can use many tokens at once, so fresh `jti` values show up alongside repeated ones within that window. Reuse of a token also stops when the gateway answers 401 to it.

**Do Google Cloud and authorization servers see repeats too?**
They behave differently from a gateway. A gateway receives the same token on many requests, whereas Google Cloud and an authorization server each see a token once per exchange.